# Code review: a curl script for the Claude API's Create Invite endpoint

A teammate submitted this shell script to invite a new colleague to a Console organization:

```bash
curl https://api.anthropic.com/v1/organizations/invites \
    -d '{"email": "user@example.com", "role": "admin", "rbac_group_ids": ["string"]}'
```

**Authentication is missing.** The request carries no credential. Anthropic's example call for this endpoint passes the API key as a bearer token, in the header `Authorization: Bearer $ANTHROPIC_API_KEY`. Wrap that header in double quotes so that the shell expands the variable.

**Two more headers belong here.** The body is JSON, so add `Content-Type: application/json`. The example call also sends `anthropic-version: 2026-10-21`, a header that is optional on this endpoint.

**The role is not allowed.** `admin` cannot be assigned through the API. A Console or API organization accepts `user`, `developer`, `billing` or `claude_code_user`.

**Drop `rbac_group_ids`.** A non-empty array is accepted only for a Claude Enterprise organization with RBAC groups, and it requires a key with the `write:rbac_groups` scope. The field is optional, so the smallest valid body holds just `email` and `role`.

With those changes the script becomes:

```bash
curl https://api.anthropic.com/v1/organizations/invites \
    -H 'Content-Type: application/json' \
    -H 'anthropic-version: 2026-10-21' \
    -H "Authorization: Bearer $ANTHROPIC_API_KEY" \
    -d '{"email": "user@example.com", "role": "user"}'
```

The `user` role in the revised body is accepted by Console, API and Claude Enterprise organizations alike.